# Decision guide: prompt, custom instruction, Project or skill?

Claude offers four places to put guidance. The nature of the work decides which one fits.

**The task happens once, or you are exploring.** Use a regular prompt. Explain what you want, give context and refine the output. A skill pays off on repeated work, because it is active everywhere you use Claude and spares you from uploading the same materials and restating the same standards.

**The preference holds for everything Claude does for you.** Use custom instructions, which are general preferences about how Claude works with you and apply universally. "Keep explanations concise" and "ask clarifying questions before starting" are typical.

**Context builds up over time.** Use a Project, a workspace that keeps uploaded documents and conversation history together. A launch whose plans keep changing, research that extends earlier findings and a campaign running for weeks all qualify. The limit to remember is that a Project is bounded, so what you upload there exists nowhere else.

**A repeatable procedure should apply automatically.** Use a skill, a packaged approach that Claude loads only when it is relevant. Brand guidelines, an analysis framework and a report format belong here. A skill can carry much more detail than custom instructions, including long instructions, whole reference libraries and detailed frameworks. "When creating financial models, use this validation framework" goes in a skill because it concerns financial modeling and nothing else.

**You need accumulated context and a standard procedure.** Use a Project and a skill together.

Choosing a skill requires Code execution and file creation to be on. Skills are available on Free, Pro, Max, Ultra, Team and Enterprise plans.